**How Slack channel setup fails in the Claude Tag API**

The Claude Tag API, a beta for Claude Enterprise organizations that requires the header `anthropic-beta: experimental-claude-tag-2026-10-21`, handles a Slack channel setup request in two stages. It first sets the channel up, and it then applies the settings carried in the request. A channel setup error reports that stage one succeeded and stage two did not. Because a channel was set up along the way, the error response includes the new channel's ID in `error.details.slack_channel_id`:

```json
{
  "type": "error",
  "error": {
    "type": "invalid_request_error",
    "message": "settings.model: must be a model the organization is offered",
    "details": {
      "error_code": "slack_channel_set_up_settings_refused",
      "slack_channel_id": "slch_011CZkZmRt4vNq8sHbYw2KdX"
    }
  },
  "request_id": "req_018EeWyXxfu5pfWkrYcMdjWG"
}
```

Three fields carry the useful information. `error.details.error_code` identifies the cause, `error.message` names the setting and the reason, and `error.details.slack_channel_id` identifies the channel.

The code shown here, `slack_channel_set_up_settings_refused`, arrives with status `400` and a message of the form `settings.{setting}: {reason}`, where braces mark the parts that vary. In this example the setting is `model`. The channel remains set up, but it has nothing stored. After correcting the setting, you can either change the channel's settings or send the setup request a second time.

Setup behaves differently when the channel is already set up. The request then acts as an update, and the errors it returns are those of an update. A refusal in that case leaves the channel's stored values as they were, with one caveat: the reply mode is subject to an exception after a `409`.